**First key versus replacement key on the Agent Proxy VM**

Installing `/dev/null` over an existing file wipes its contents, which is why one setup step for Claude Code's self-hosted Agent Proxy (public beta) applies only to new installations. On first setup, an empty file owned by `agent-proxy` at mode 600 must exist before the key is issued on claude.ai. During key replacement, leave the step out. The command in question creates the Agent Proxy key file:

```bash
sudo install -m 600 -o agent-proxy -g agent-proxy /dev/null /etc/agent-proxy/agent-proxy-key
```